Seed scripts for a demo database run to thousands of SQL lines. The developer of a sample-data generator wants to watch Claude Opus 5.6 produce the script as it goes. The Claude API option for this is eager input streaming, which sends a large tool input, such as a file's `contents`, while Claude generates it.

In a Python tool definition dict, the flag is a top-level key beside `name`, `description` and `input_schema`:

```python
tools = [
    {
        "name": "write_file",
        "description": "Write text to a file at the given path",
        "eager_input_streaming": True,
        "input_schema": {
            "type": "object",
            "properties": {
                "path": {"type": "string"},
                "contents": {"type": "string"},
            },
            "required": ["path", "contents"],
        },
    }
]
```

There is a cost. With the flag set, the server no longer validates that tool's input, so the generator has to validate the parsed input itself before it runs the tool.